`default_installation_preference` is an optional field on the `marketplace_created` activity, which the Claude Compliance API (`GET /v1/compliance/activities`) returns when an admin has created an organization marketplace. The field gives the default installation preference that the marketplace was created with: `required`, `auto_install`, `available` or `not_available`. That default applies only to the marketplace's plugins that have no preference of their own. If no default was set, the field is absent.